**Letting automation change spend limits on a Claude apps gateway**

A CI job that has to set or delete spend limits on a Claude apps gateway, and list them too, authenticates by sending a static key in the `x-api-key` header. Choose a value of 32 characters or more, and give it an `id` that no other admin key uses, including the read-only ones in `read_keys`. The entry goes in `gateway.yaml` under the `admin` block's optional `write_keys` array.

```yaml
admin:
  write_keys:
    - { id: ci, key: "${GATEWAY_ADMIN_WRITE_KEY_CI}" }
```